Automated sync in Argo CD or a similar tool has to be off while you upgrade self-hosted Claude Managed Agents on Kubernetes, if that tool manages the deployment. Left on, it can undo your changes and restart what you stop. Two conditions must hold before you turn it back on: everything runs again, and the tool's source matches what you deployed.